A checklist for a climbing gym's booking assistant has one vague entry: "verify the auth server rejects bad setups." The developer wants concrete steps. The assistant's agents run on self-hosted Claude Managed Agents, and a Keycloak realm accepts the workload authorization grants that the deployment signs.

Keycloak doesn't check `typ`, `agent_id` or `resource` in these grants, so realm settings make up for those checks. Four deliberate changes test the realm:

1. For each role, remove only that role from the test agent's user.
2. Change the MCP server's URL in every scope's mapper.
3. Change the **Custom audience mapping** value.
4. Replace the `jwt-claim-enforcer` executor's claim name with one that grants lack.

After each change, the test agent calls a tool, and the developer reads the result in the session's deployment log before undoing the change. Every change except the role removal can stop any agent.